Graduate student Oluwaseun wants two small facts at the bottom of Claude Code: which model is active and what share of the context window is used. Creating a separate script file and marking it executable feels like too much for one short line.

No file is needed. The `command` field of the Claude Code `statusLine` setting, which configures the status line bar, runs in a shell. It can therefore hold an inline command in place of a script path. This one uses `jq`, a command-line JSON parser that may need installing, to read the JSON session data:

```json
{
  "statusLine": {
    "type": "command",
    "command": "jq -r '\"[\\(.model.display_name)] \\(.context_window.used_percentage // 0)% context\"'"
  }
}
```

Placed in `~/.claude/settings.json` or project settings, it prints the model name in brackets followed by the context percentage. The `// 0` supplies zero when the percentage is null.